**No project listing in the project tag endpoints**

The project tag endpoints, part of the Admin API for Claude Enterprise and currently in beta, read and set labels on claude.ai projects but never list the projects. The caller supplies each ID. How easy that is depends on the prefix. A `chan_` ID, used by a project in the new projects experience, can be copied from the project's claude.ai URL. A `claude_proj_` ID, used by a classic project, can't be obtained that way, because the ID shown in a classic project's URL is a different one.